An assistant that sends the same long instructions on every call can benefit from reusing that content. On December 17, 2024, Anthropic put the possible savings in the Claude API at up to 80 percent in latency and up to 90 percent in cost. From January 15, 2025, setting a cache breakpoint caused the API to pick up the longest previously cached prefix automatically. The feature behind all of this is prompt caching.